# Worked example: a Claude Desktop policy for contractors on a Claude apps gateway

An administrator runs a Claude apps gateway for both Claude Code and Claude Desktop. Members of the identity-provider group `eng-contractors` should get one model, and their Claude Desktop installs should have auto-updates disabled and a banner shown. One entry under `managed.policies` in `gateway.yaml` holds all of it:

```yaml
managed:
  policies:
    - match: { groups: [eng-contractors] }
      cli:
        availableModels: [claude-sonnet-4-6]
        enforceAvailableModels: true
      desktop:
        isLocalDevMcpEnabled: false
        disableAutoUpdates: true
        banner: { enabled: true, text: "Contractor build: internal use only" }
```

The `cli` block carries Claude Code settings. The optional `desktop` block beside it sets three Claude Desktop settings directly, each written as a flat key name from Claude Desktop's managed configuration reference.

Adding `desktop` has a second effect: it is the opt-in for `/user/bootstrap`, the endpoint where Claude Desktop fetches its configuration. That endpoint, available with Claude Code v2.1.203 or later on the gateway server, returns 404 when the user's matching policy has no `desktop` key. Had the administrator wanted the opt-in alone, `desktop: {}` would have been sufficient.

The model is not repeated under `desktop`, because the gateway derives Claude Desktop's model list from `availableModels` in the `cli` block. Not everything in `cli` crosses over, though. If the administrator later adds `hooks` or a scoped permission rule like `Bash(npm *)`, the gateway leaves them out of the bootstrap response, since Claude Desktop has no equivalent for them.

One tempting addition would stop the gateway from starting: `bootstrapUrl` under `desktop`. Claude Desktop reads that key only from MDM or local files, and the gateway rejects keys of that kind at boot.